**How to set up and start an outside counsel review in Claude Cowork**

These steps prepare Claude Cowork to review one law firm's billing and budgets ahead of a conversation with the firm's relationship partner.

1. **Connect your tools.** Add a connector for each tool you want Claude to use. The suggested set for this review is iManage, NetDocuments and Microsoft 365. Permissions and access remain under your control.

2. **Gather the reference files.** Put your outside counsel billing guidelines and your matter budget tracker together in one folder on your machine. An example is a folder `Legal-Ops / OC-Review-Q2` holding `outside-counsel-billing-guidelines.pdf` and `matter-budgets-FY26.xlsx`.

3. **Set the working folder.** In the Claude desktop app, choose **Add folder** and select that folder. Claude reads from it, and it writes the variance table (each matter's drift against its budget) and the talking points back to it.

4. **Save the folder as a project.** The project keeps your guidelines, instructions and memory attached, so they are in place when you review the next firm.

5. **Run the prompt.** With the folder shown in Cowork's chat bar, paste this text:

```
Pull the billing and matter data for this firm from the connected matter system. Flag entries that are off-pattern against our billing guidelines, list every matter drifting against its budget with the variance and driver, and draft the talking points for the relationship-partner conversation.
```